A developer at an online tutoring company has written a small C++ helper that starts and stops lesson recordings, but she can't see where to create it so that session events can reach it. The Windows Video SDK cloud recording example in the partner-built Zoom plugin (anthropics/knowledge-work-plugins) places it inside the delegate, the class that receives the SDK's callbacks. `MyDelegate` inherits from `IZoomVideoSDKDelegate`, its constructor takes an `IZoomVideoSDK*`, and it creates the example's `RecordingManager` wrapper and stores it as a private member:

```cpp
class MyDelegate : public IZoomVideoSDKDelegate {
private:
    RecordingManager* m_recordingManager;

public:
    MyDelegate(IZoomVideoSDK* sdk) {
        m_recordingManager = new RecordingManager(sdk);
    }
    // ... other callbacks
};
```

Because the wrapper is a member, the delegate's join, leave and recording-status callbacks can all use the same object. `RecordingManager` belongs to the example and wraps the SDK's recording helper.